An IT architect planning a Claude Enterprise deployment worked through the reasons to run more than one organization and reached the question of whether any part of the company must be kept away from another part's data. If regulation or a contract requires that wall, Claude Enterprise is split along a data-isolation line. An organization is the boundary around members, groups, settings, and data, and content made in one isn't reachable from another. The boundary goes exactly where the isolation requirement sits, and each organization is configured as its own rollout. One step comes first: the company's compliance owner must confirm that an organization boundary satisfies the requirement. A unit that merely wants stricter controls doesn't qualify, since groups and roles cover that inside one organization.